**Am I right that the Computer Use Demo uses one tool for both linting and formatting?**

Yes, Ruff does both jobs in the Computer Use Demo in anthropics/claude-quickstarts. The first command below lints the code and the second formats it:

```bash
ruff check .
ruff format .
```

The enabled rules are listed in `ruff.toml`. Ruff is one of three code quality tools named in the project's contributing guidelines. Pyright handles type checking, and its configuration lives in `pyproject.toml`. Pre-commit runs automated checks before commits, and its hooks are installed during development setup with `pre-commit install`.